**Which Claude API can be traced no matter where it runs?**

*I maintain an internal wrapper library, and teams point it at whatever platform they use. What can I promise will be traceable with OpenTelemetry for everyone?*

Promise the Messages API. It's the single API whose OpenTelemetry status is "Available" on all seven platforms: the Claude API, Claude Platform on AWS, Claude Models on Google Cloud (Anthropic managed), Amazon Bedrock, Amazon Bedrock (bedrock-runtime), Claude Models on Google Cloud (Google managed), and Microsoft Foundry. On every one of them the support extends to all models, so your teams' model picks don't change the answer. Don't extend the same promise to Managed Agents, which is listed only for the first three platforms in that list.